**Q: Reviewing two Claude API integrations, one Ruby and one PHP. Both authors put the general status exception at the top of their handlers. What order should I ask for?**

Ask them to move it to the bottom, since clauses run from the most specific class to the base class. With the Anthropic Ruby SDK the chain is:

```ruby
rescue Anthropic::Errors::NotFoundError
  # 404
rescue Anthropic::Errors::RateLimitError
  # 429
rescue Anthropic::Errors::APIStatusError
  # other error statuses
```

The Anthropic PHP SDK follows the same sequence with its own names, which come from `Anthropic\Core\Exceptions`:

```php
catch (NotFoundException) ... catch (RateLimitException) ... catch (APIStatusException)
```

In both languages the 404 class comes first, the 429 class second and the status base class last. Check too that the Ruby author wrote the full `Anthropic::Errors::` prefix.